**I've inherited a third-party Claude Desktop deployment on Macs with a mix of .dmg and old .pkg installs. What's the full procedure for putting the newer .pkg on top?**

There are three steps, in this order:

1. Send a `GET` request to `https://claude.ai/api/desktop/darwin/universal/pkg/latest/redirect`, don't follow the redirect, and take the version number from the `Location` header.
2. Hold off until that number is 7.37095.0 or later and at least as new as the Claude Desktop installed on the Mac.
3. Push the `.pkg` through your MDM, not repackaged, at a time when Claude Desktop isn't running.

Step 2 protects you from a misleading result: given an older package, macOS leaves the newer app in place and still calls the install successful.